**Q: What actually consumes `is_subjective` in Claude for Manufacturing, and why does it need it up front?**

The consumer is the plugin's `root-cause-capa` skill. The ncr-writeup skill sets `is_subjective: true` on a finding that was observed but not measured, such as "It sounded rough." According to ncr-writeup's requirement-citation reference, `root-cause-capa` needs that flag before it tries anything, because it cannot run a computed pattern check against a characteristic that was never measured. With the flag on the nonconformance report (NCR), `root-cause-capa` knows about the missing measurement from the start. The reference's wording is that "it needs to know that rather than discovering it."